How much header code has to be rewritten for a 0.x to 1.x upgrade of the `anthropic` Python SDK? Typically none. Text values under distinct names can be left alone. An edit is due where a value is `bytes` (call `.decode()`, or 1.x raises) and where the application relied on two differently cased copies of a name both going out (join the values with a comma). That second case is the only one touched by case-insensitive header merging.